A newsroom's tooling developer is asked to put the breaking-news Slack channel's Claude settings under Terraform. Nobody remembers whether an editor configured Claude there months ago, and he doesn't want to wipe out instructions by accident.

One check settles it. Before adding an `anthropic_beta_claude_tag_slack_channel` resource from Anthropic's Terraform provider, he looks up the channel with the Claude Tag API (in beta, Claude Enterprise organizations only).

If the lookup doesn't return the channel, he can simply add the resource, which sets the channel up in Claude Tag.

If the lookup does return it, the channel has been set up already. He then either imports the channel into Terraform or writes out each setting he wants to keep. The check matters because the first apply on an existing channel clears stored settings that `settings` omits, with no way to restore them.